**We keep spawning reviewer subagents and we're close to the thread cap in Claude Managed Agents. Most of them are done and just sitting there. Do they drop off the count on their own?**

No. In Claude Managed Agents (beta, header `managed-agents-2026-04-01`), a multiagent session holds at most 25 child threads at a time, and idle threads count until they're archived. Archiving is optional, but doing it for a thread that has completed its work gives its place back. With the Python SDK, where `client`, `session` and `thread` are your client, session and finished thread:

```python
archived = client.beta.sessions.threads.archive(thread.id, session_id=session.id)
print(archived.status, archived.archived_at)
```

The returned object carries `status` and `archived_at`. The call succeeds only for an `idle` thread. The primary thread, advisor consultation threads and workflow run threads don't count toward the 25.